**Trimming noisy tool results before Claude reads them**

Fatima's build-fixing agent runs tools that return thousands of lines of progress output, and only the last few lines matter. She wanted to shorten those results before the model saw them. Her workaround idea was to rewrap each tool as an MCP (Model Context Protocol) tool so she could alter its output.

That rewrapping is unnecessary in the Claude Agent SDK for Python. Version 0.1.74 added `updatedToolOutput` to `PostToolUseHookSpecificOutput`, the output type for PostToolUse hooks, which run after a tool call. The field replaces any tool's output before it reaches the model, and it is not limited to MCP tools.

Fatima writes a PostToolUse hook that extracts the relevant lines and puts her shortened version in `updatedToolOutput`. The model then receives her replacement in place of the original result.